You launched a recurring agent with no spending limit and now want future runs held to $5 apiece. In Claude Managed Agents (beta), express the figure as a string of cents, `"500"`, and send it to the existing scheduled deployment. With the Python SDK the call is `client.beta.deployments.update`, and reading `budget.max_list_cost.amount` on the result confirms what was saved.

```python
updated_deployment = client.beta.deployments.update(
    deployment.id,
    budget={
        "type": "limit",
        "max_list_cost": {"amount": "500", "currency": "USD"},
    },
)
print(updated_deployment.budget.max_list_cost.amount)  # 500
```